Say an agent on Claude Fable 5.2 works through a very hard, long-running coding job at the default `high` effort, and your measurements show better results one level up. That measured gain is the case for `xhigh`. A different question, how far the model can go at best, calls for the top level of the effort parameter, which controls thinking depth. Keep that level for ceiling measurements and for the uncommon task with no concern for time or tokens. Its name is `max`.